`tool_use_id` links a `tool_result` block to its `tool_use` block in the message `content` that the Compliance API returns for Claude Enterprise chats. Such blocks record Claude's work when a chat in the unified Claude experience continues in a session in the cloud, and that chat comes back as one chat. A `tool_use` block gives the tool's `name` and `input`. A `tool_result` block gives the output and can also hold connector text kept in a file. Exceptions are listed under "What chat messages do not return."